Daniel's team works in Claude Code and has an internal Model Context Protocol (MCP) server for their build system. He wants the server to tell Claude Code when a build finishes, and his first design delivers those notices by webhook.

The relevant feature is the MCP Events extension (`io.modelcontextprotocol/events`), which lets a client subscribe to upstream events and receive them by poll, push or webhook. According to the community-maintained MCP Extension Support Matrix, Claude Code supports Events with only the poll and push delivery modes, not webhook. Daniel therefore designs for poll or push. His server must also declare support in the `extensions` field of its capabilities, because an extension is used only when both sides declare it. Most Events implementations in the matrix predate SEP-3415 reaching Final and track the draft specification.